`read:org_audit` maps to five groups of endpoints on an Enterprise Admin API key in Claude Enterprise:

* Every read endpoint of Admin API user management
* Every read endpoint of the Compliance API
* Every Plugins API `GET` endpoint
* Every Connectors API `GET` endpoint (beta)
* The IP allowlist read endpoint (beta)

The list ends there. Other APIs, including the Spend Limits API and the analytics APIs, aren't covered by this scope.